**Quick reference: composing a Compliance API Activity Feed request**

**Purpose.** Use the Activity Feed to review activity across an organization: authentication, chats, files, projects, administration, and platform events. It reports hundreds of activity types in reverse chronological order.

**Endpoint.** `GET https://api.anthropic.com/v1/compliance/activities`

**Headers.** Send `x-api-key` and `anthropic-version: 2026-10-21`. The required scope is `read:compliance_activities`. An Admin API key (`sk-ant-admin01-...`) can make the call, and so can a Compliance Access Key (`sk-ant-api01-...`) that holds the scope.

**Filters.**

| To narrow by | Parameter | How to write it |
| --- | --- | --- |
| Activity type | `activity_types[]` | Once per value |
| Who acted | `actor_ids[]` | Once per value |
| Organization | `organization_ids[]` | Once per value |
| Start of a time window | `created_at.gte` or `created_at.gt` | Dotted sub-parameter |
| End of a time window | `created_at.lte` or `created_at.lt` | Dotted sub-parameter |

The brackets are part of the parameter name. Asking for two activity types means writing `activity_types[]=` twice.

**Combining filters.** A time bound works together with the other filters. This call selects file uploads from April 1, 2026 onward:

```bash
curl --fail-with-body -sS -G \
  "https://api.anthropic.com/v1/compliance/activities" \
  --data-urlencode "activity_types[]=claude_file_uploaded" \
  --data-urlencode "created_at.gte=2026-04-01T00:00:00Z" \
  -H "x-api-key: $ANTHROPIC_COMPLIANCE_ACCESS_KEY" \
  -H "anthropic-version: 2026-10-21"
```

**Caution.** Adding `organization_ids[]` removes activities that belong to an account from the results. When the goal is one organization's sign-ins and sign-outs, make the request with a key restricted to that organization.